Starting with `https://`, ending in `/invoke`, and showing the model ID's position with `{model}`: a route such as `"https://llm-gateway.example.com/v1/model/{model}/invoke"` does all three. A self-hosted Claude Managed Agents server expects this shape when your model gateway accepts Amazon Bedrock's InvokeModel format. The IDs that the gateway expects are listed in a map:

```yaml
model_map:
  claude-opus-5-6: "us.anthropic.claude-opus-5-6"
  claude-sonnet-5: "us.anthropic.claude-sonnet-5"
```

The route is set in `inference.gateway.url`, and these rules belong to `format: bedrock-invoke` under the `gateway` provider.